**Plan and role needed to put a connector up for review**

A developer on a Team or Enterprise plan who has finished an MCP (Model Context Protocol) server for Claude needs an Owner to send it in, because an Owner is the one who submits on those two plans. On other paid Claude plans, anyone can make the submission. A paid plan is the condition in every case. These rules decide who may submit a connector to Claude's directory.